Closing the pairing window in the Claude desktop app does not stop a paired Bluetooth LE device from being reconnected. A user opens that window to pair a device for the first time, to look at the stats panel, or to drop a folder on its drop target, and can otherwise leave it shut. Reconnection after pairing happens automatically in the background, handled by the Hardware Buddy BLE bridge.